A style-guide generator at a greeting-card company crashes when it calls a string method on one employee's saved instructions. The developer assumed that everyone returned had filled in both settings. Claude's Compliance API user preferences endpoint, `GET /v1/compliance/organizations/{org_uuid}/user_preferences` (beta, Claude Enterprise only, scope `read:compliance_user_data`), behaves differently. With no query parameters it returns the first page of members who set at least one value, either `conversation_preferences` (claude.ai's **Instructions for Claude**) or `cowork_global_instructions` (Cowork's **Global instructions**), and it leaves out members whose instructions are withheld. One field can therefore still be `null`:

```json
{
  "user": {
    "id": "user_01WxYzAbCdEfGhJkMnPqRsTu",
    "email_address": "priya@example.com"
  },
  "conversation_preferences": "Keep answers brief and cite sources.",
  "cowork_global_instructions": null
}
```

The generator should check each field for `null` separately, and follow `next_page` to reach later pages.